Leila, a regulatory writer at a university hospital, wants a checklist of what should be on paper once the FDA groundwork for a new drug study has been researched. Anthropic's clinical-trial-protocol skill, in the anthropics/healthcare GitHub repository, ends Step 2B.4, its IND (Investigational New Drug application) requirements step for all drug and biologic pathways, with four items for Claude to document.

The first is the IND submission strategy, including Type A/B/C meeting needs. The second is a mitigation plan for clinical hold risk, following the skill's risk assessment under 21 CFR 312.42. Third come the relevant CFR citations, with 21 CFR 312 for the IND. Last is compliance with ICH guidelines: E6 (GCP, good clinical practice), E9 (statistics) and E10 (control group). The skill does not replace FDA Pre-Submission meetings or legal review.